Custom commands and capabilities kept in a Claude Code plugin directory can be brought into a Python application through code. The Claude Agent SDK for Python made this possible in version 0.1.5. A local plugin is identified by its path, using the type `SdkPluginConfig`, and is specified in the `plugins` field of the SDK's options type, `ClaudeAgentOptions`.